**Using Vercel in a thread that was already open**

Someone continuing a Claude Tag conversation that began before Vercel was connected should name the service, for example by asking `@Claude` to use Vercel to check a deployment's status. Naming it is how an existing thread starts using the connector. A thread started after the Vercel connector was added needs no such step in a channel where it is on, because new threads pick it up automatically.